**One immediate retry, no more**

You can't see when `auth.claude.com` replaced a customer's refresh token, yet a retry has to arrive within 30 seconds of that moment. Measure from the first send and allow for transit. A retry that returns tokens makes them the only pair to keep. One that fails, goes unanswered, or can't leave in time means the token is never sent again. Linked billing in the Claude Platform OAuth beta prescribes this single retry for uncertain outcomes: a connection dropped after sending, or any `5xx` except a `503` carrying both `retry-after` and top-level `"type": "error"`.